**Q: What are the steps when the IP Counsel plugin drafts an outgoing DMCA takedown?**

Outgoing notices are handled by `/ip-legal:takedown --send`, a mode of the takedown skill in the ip-legal (IP Counsel) plugin of Anthropic's anthropics/claude-for-legal repository. The skill has Claude work through five items before drafting: identifying the copyrighted work, identifying the infringing material, a fair-use gate (*Lenz*), good-faith belief, and accuracy/authority. A gate is a checkpoint that has to clear before the work goes further. After those items, Claude drafts the §512(c)(3) notice. It then runs what the skill calls the loud gate, covering perjury and §512(f), before delivery. Writing the output is the last step.